**Where the wording for a "your comment was flagged" notice can come from**

Imagine a forum member whose reply is stopped by a moderation filter built on the Claude API. That member needs two pieces of information: the reason the reply was flagged and a way to reword it acceptably. Giving informative, constructive feedback of this kind is recommended for production systems, both for blocked input and for flagged responses. The moderation prompt can ask Claude to include its reason in the JSON verdict, and the application can then pass that reason along. In Anthropic's example prompts, the field that carries the reason is named `explanation`.